# Worked example: the data behind a D2 finding

Suppose the fraud-detection skill in the anthropics/healthcare plugin flags a pair of procedures billed with modifier 59. Its outputs describe "indicators consistent with [scheme]" for SIU review and are not a determination of fraud. The reference data enters at three points.

**Detection.** Detector D2 joins the claims against the NCCI Procedure-to-Procedure edits in `ptp` and `ptp_medicaid`. CMS publishes these as quarterly zips; the filename spans parts f1 through f4 and contains a `v###` version that has to be re-probed every quarter. The other NCCI edit set, the Medically Unlikely Edits in `mue` and `mue_medicaid`, is also a quarterly zip but feeds D1 and D11 instead.

**Exposure.** Dollar exposure draws on `pfs`, the Physician Fee Schedule (PFS) RVU file, named `rvu{yy}{q}-updated-MM-DD-YYYY.zip`. Because the date suffix is unpredictable, the current name is found by re-probing the PFS RVU page.

**Adjudication.** The question at this stage is whether the modifier-59 pair was clinically distinct. Two static policy texts taken from CMS PDFs support it: `policy/mln1783722.txt`, the MLN modifier-59 document, and `policy/ncci-policy-ch1.txt`, NCCI Chapter 1. These documents are renumbered on occasion. Adjudication may dismiss or downgrade the finding but may never add one or change a dollar.

**Licensing.** The NCCI and PFS files in this example carry the American Medical Association's standard license notice, as do the Medicare Coverage Database datasets; it can be seen in the header of any fetched NCCI file. The AMA holds copyright in CPT codes and descriptions, so a valid AMA CPT license is required, and payers processing claims typically hold one. The tool reads files fetched under the user's license and redistributes no CPT content.